A supervising editor signs off research notes and wants a fixed set of headings for his last read of a quarterly results report. Step 15 of the earnings-analysis skill in Anthropic's anthropics/financial-services repository supplies a quality checklist that is to be verified before publishing. It has five areas: Content, Formatting, Accuracy, Citations and Timeliness. Citations is the one area marked mandatory. Each heading carries its own checkboxes. Content asks, for example, whether the beat or miss is quantified, Formatting whether the report runs 8-12 pages, Accuracy whether numbers match reported results exactly, and Timeliness whether all data is from the latest quarter. The checklist opens Phase 5, Quality Check & Delivery, which the workflow budgets at 30 minutes, so he would run it after the report is written and before delivery.